**Skills endpoints: how do I look one up by ID, and how do I remove it?**

Both actions in the Claude Skills API use `/v1/skills/{skill_id}`. `GET` on that path is GetSkill, which returns the skill's details, and `DELETE` is DeleteSkill, which deletes the skill. The collection path `/v1/skills` handles the other two basics: `POST` creates a skill (CreateSkill) and `GET` lists skills (ListSkills).

```http
GET /v1/skills/skill_abc123
anthropic-version: 2026-10-21
x-api-key: <key>
```

Here `skill_abc123` stands in for your own skill's ID. The key can also go in `Authorization: Bearer <key>`. The Skills API has left beta, which means these calls work without an `anthropic-beta` header.